At the end of the month, Rosa, who manages a car wash chain, wants to review what went back and forth with customers: how much was sent and what people wrote about. Scrolling through every thread in GoHighLevel would take her an afternoon.

The Conversations & SMS for GoHighLevel plugin from MakeBox includes a skill named `export-messages` for this job. It reads all GoHighLevel messages of a period and turns them into a table, numbers and topics for review. Its description says to use it when someone asks to export or download messages, SMS or emails, or asks how many texts were sent. Rosa can tell Claude the period, such as last month, and ask for an export of the messages.